**We'd love to see which laptop each Claude Code telemetry event came from. Is there a way to get the machine name in there, and can a developer's own setting override it?**

Yes to the first question, no to the second. In your organization's JSON settings in the Enterprise Admin Console, set `OTEL_RESOURCE_INCLUDE_HOST` to `1` in `env`. Claude Code 2.1.336 or later then adds the computer's name as `host.name` and its ID as `host.id` to each OpenTelemetry record. Your value replaces whatever value the developer's settings or the computer's managed settings hold.

The setting also applies when you leave **OTLP endpoint** empty. In that case, the computer's name goes to the collector that the developer's settings or the computer's settings name.